A recipe app lets Claude save recipes through a tool whose input streams in as it is written. One day a saved recipe stops right before a quoted phrase. The developer had wrapped parsing in an exception handler, yet nothing was ever thrown.

The tool sets `eager_input_streaming: true`, which makes the Claude API send tool input unbuffered and unvalidated. The Python and TypeScript Claude SDKs accumulate those fragments with a tolerant partial-JSON parser. Malformed input therefore often comes back as a silently truncated object: an unescaped inner quote ends the string early, and trailing garbage is dropped. An exception handler alone misses these cases.

The fix is to validate the parsed input against the tool's schema before running the tool. In a TypeScript manual loop that is `schema.safeParse(block.input)`. In Python it is a pydantic model or explicit type checks. Input that fails is treated as invalid JSON, and the tool does not run.